A help desk coordinator has a problem with three parts. His company labels tickets with its own category scheme, angry or complicated cases sometimes land in the wrong place, and staff need help wording replies quickly. Assembled Assist, the AI agent and copilot from Assembled, uses Claude for each of these, according to Anthropic's case study. For labels, it performs dynamic ticket categorization using meta-prompting that adapts to each customer's unique taxonomy, meaning that company's own set of categories. For assignment, it routes cases between AI and human agents based on case complexity and customer sentiment. For replies, it provides real-time response generation and enhancement.